**Q: One piece of the MakeBox plugin has "ai-agents" in its name. That means its job is building agents for me, correct?**

That is not how it is described. The component is makebox-crm-ai-agents, part of the AI CRM by MakeBox plugin in the Claude marketplace, and its stated role is explanatory: "Explain the availability of AI agents and knowledge-base operations in the AI CRM by MakeBox Claude directory profile." It covers two subjects, AI agents and knowledge-base operations, and it tells you about their availability in that directory profile. It belongs to a plugin whose overall purpose is working with an authorized CRM (customer relationship management) location through MakeBox MCP.